Admins who want to retrieve their organization's audit logs programmatically gained a way to do so on the Claude Platform as of March 30, 2026. On that date Anthropic announced that such access, spanning a whole Claude Platform organization, was available. An audit log here is a record of security-relevant events, including logins and workspace changes. The tool that exposes those records is called the Compliance API.